A landscaper keeps emailing prospects "just checking in" every week and gets silence back. She wants to know what her follow-ups should say instead.

The outreach-composer skill in Anthropic's Small Business plugin addresses this in its sequence patterns reference, which sets the structure and cadence of a message series for four scenarios: cold outreach, warm or referral outreach, post-meeting follow-up, and re-engagement of a quiet customer. One rule underlies all four patterns: every message adds something new. The skill's reasoning is that a touch whose only content is "checking in" teaches the recipient to ignore the sender.

For the landscaper, that means first identifying which scenario each prospect is in, then giving each message its own angle. In the cold pattern, for example, the messages move from a trigger to a comparable result, then to something useful, then to a close-out.